**I ran the MCP tunnel verification loop and it stopped after a single "Verified" line. Did it skip the rest, or is one line enough?**

One line isn't enough. The script for a Claude Enterprise MCP tunnel release goes through the Helm chart, `tunnel-gateway` and `tunnel-client` in turn. It prints `Verified` and the reference only when an artifact passes both the cosign signature check and the provenance check, and it exits at the first failure. Your single line means the chart passed, `tunnel-gateway` failed, and `tunnel-client` was never tested. Don't deploy a release with fewer than three lines; look up the verification failure and fix it. With three, deploy by those digests, and copy the release to a private registry if you use one.